**A pastry kitchen helper with a narrow audience**

Only professional bakers subscribe to a certain Claude-based app. They ask about lamination, oven schedules, or their own bakery's uploaded recipe files, and the app shows Claude's reply unchanged. The founder assumes the small subject area makes the product a restricted one.

Under Claude Platform's classification, which labels offerings promptable or non-promptable by what end customers can do, this app is promptable. When end customers ask in their own words and get Claude's answers as written, the assistant is promptable even if it is built for one profession, covers one field, or works only over their company's documents.

A domain or company-data assistant is non-promptable only if it answers solely from sources the developer controls, checks each reply against them, and declines everything else. The bakery app does none of this checking, so the founder should classify it as promptable.